**Upgrading to Claude Sonnet 5.6: does trimming old turns still work?**

*Our chat backend shortens earlier messages to save tokens and resends the thinking blocks. I heard the check on that only hits some accounts.*

For Claude Sonnet 5.6 it hits all of them. The preserved-thinking check, also called the history-editing check, rejects a thinking block with a 400 when the system prompt, tool list or an earlier message changed since the block was produced. Four models enforce it on every account: Claude Fable 5.2, Claude Mythos 5.2, Claude Opus 5.6 and Claude Sonnet 5.6.

Before moving to any of those four, change the backend so it stops rewriting history that precedes thinking blocks it still sends.